Setup has written a fresh certificate for a newsroom's Claude Enterprise MCP tunnel, which runs on Docker Compose and serves its story archive. The `openssl verify` check printed `OK`, but the engineer can't tell whether the running proxy has picked up the certificate signed by the newly added certificate authority (CA).

The proxy's log shows it. From the deployment directory, rerun this command:

```bash
docker compose logs --since 1h mcp-proxy
```

Look for `TLS certificate reloaded` with a time after setup ran. A line from before setup ran doesn't count. If the line is still missing after 2 minutes, stop waiting and create the proxy and tunnel client containers again instead. For research preview tunnels in claude.ai, these instructions hold on release 3.0.0 or later.